A calendar entry by itself is never enough for Claude to say what happened on a sales call. It needs an actual account of the conversation, and it prefers a transcript or call analysis from a connected `~~conversation intelligence` tool such as Zoom or Gong. Failing that, it uses call recording activity in Common Room, then whatever notes the seller has, and with nothing available it requests notes. This ordering applies when a seller asks to log a call through call-prep, a skill in the Common Room plugin.